**BioRender connector for Claude**

The BioRender connector lets Claude search BioRender's extensive collection of scientific figure templates and icons. Claude looks through the collection for relevant content, with the goal of creating figures faster. BioRender is among the scientific research and discovery connectors in Claude for Life Sciences, Anthropic's offering for life sciences researchers and organizations.